**How to set a member's role to `user` with curl and the Claude API**

This procedure uses the Claude API's Update User endpoint to give an organization member the `user` role.

1. Put the member's User ID in the shell variable `USER_ID`. The endpoint identifies its target through the `user_id` path parameter, a string that fills the last segment of `/v1/organizations/users/{user_id}`. An ID looks like `user_01WxYzAbCdEfGhJkMnPqRsTu`.
2. Put the API key in `ANTHROPIC_API_KEY`. The request below sends it as a bearer token in the `Authorization` header.
3. Run the request, with the new role in the JSON body:

```bash
curl https://api.anthropic.com/v1/organizations/users/$USER_ID \
    -H 'Content-Type: application/json' \
    -H 'anthropic-version: 2026-10-21' \
    -H "Authorization: Bearer $ANTHROPIC_API_KEY" \
    -d '{
          "role": "user"
        }'
```

4. Read the response. The endpoint answers with an `OrganizationUser` object, and a sample 200 body includes `id`, `added_at`, `email`, `name`, `role` and `type`. The `added_at` field is a timestamp such as `2024-10-30T23:58:27.427722Z`, and `type` holds the string `"user"`.

The `anthropic-version` header in step 3 is a string, and it is optional for this endpoint. The request here sends the value `2026-10-21`.

One point about the response is easy to misread: `type` and `role` are separate fields. A `type` of `"user"` says nothing about the member's role, because the sample response pairs `"type": "user"` with `"role": "admin"`. Check `role` to see the member's organization role.